A procurement lead at a manufacturer gets a request from the engineering department to buy an autonomous coding platform from a partner company. The manufacturer already has a commitment with Anthropic, and he wants to know whether the new purchase can count against it. For Factory, the Claude-powered autonomous software engineering platform, the answer is yes: Factory is available through the Claude Marketplace, and an organization with an existing Anthropic commitment can apply that commitment to buying it. The condition is that such a commitment already exists. To start, he can choose "Request to buy" on Factory's Marketplace listing, which also invites organizations to contact the team to find the right path for them.